# Memo to a product lead: what agreeing to a customer-held bucket commits us to

You asked what happens if we tell Harbor Freightworks that their Enterprise Frontier Safeguards (EFS) storage can live in their own cloud account. We run on Claude Platform, which is the platform that the setup steps for a customer's bucket and key are written for. A product on another platform would have to start from the EFS availability information.

**The work is shared.** Harbor can use Amazon S3 or Google Cloud Storage. We register the bucket, Harbor creates the bucket and any key, and afterward we link a workspace to them. The schedule therefore depends on their engineers as well as ours.

**One conversation comes first.** EFS is in beta, and during the beta we talk to our Anthropic account team before attaching a customer's bucket or registering a customer's key. The reason reaches beyond Harbor: the attach can affect whether Transcripts and Safety Cases arrive in our organization's buckets, and our own bucket is among them. Please don't promise a date until that conversation has happened.

**One step can't be patched later.** Harbor's user profile has to be set at the moment we connect the bucket. It can't be added afterward, and a bucket connected without it can end up holding other customers' data. In the Claude Console this means selecting **Use this storage destination exclusively for one of your customers** along with their profile. In the Admin API it means sending `user_profile_id` with `POST /v1/organizations/external_storage`. I suggest that a second admin watch that step.